# Briefing for Claude Enterprise Admins: Project Tags and Group Skill Sharing

**Summary.** The Claude changelog reports that Project tags has reached general availability for eligible Claude Enterprise organizations, and that Claude Enterprise organizations can now share skills with a whole group.

**Project tags.** A tag here is a code that the organization already uses, attached to work in Claude. With the generally available feature, users can tag three kinds of things: projects, chats, and sessions. They can then see most of their spend by tag.

**The beta entry on tagging.** Project tagging also appears in the changelog as a beta feature. That entry reads: "Tag projects with your charge codes or client-matter numbers and see most project spend grouped by tag. In beta." It names projects as the thing being tagged and gives charge codes and client-matter numbers as the labels. The general availability entry lists chats and sessions in addition to projects.

**A limit to keep in mind.** Both tagging entries use the word "most." The view by tag is described as covering most spend, or most project spend, rather than all of it.

**Group sharing for skills.** Sharing a skill with an entire group depends on two admin actions:

1. The admin turns on group sharing for skills.
2. The admin allows sharing with the specific group.

Skills can be shared with that whole group once both actions have been taken.